List Bundles is the Claude Tag endpoint in Anthropic's beta organization API that returns an organization's Bundles, the resources that hold instructions, Plugins, GitHub repository access, credentials and domains.

```
GET /v1/organizations/claude_tag/bundles
```

Results are sorted by `created_at`, with the newest Bundle first. One kind of Bundle is left out of the response: a Bundle that Claude Tag manages for itself is not listed.